Two near-identical requests to Claude sit in a laundry pickup service's Python support bot, one for the customer's question and one for the reply after a price lookup. Somebody updated the persona in the first and forgot the second.

Routing both through a single method prevents that drift. In Anthropic's car insurance support chatbot, `ChatBot.generate_message` is the one method that calls the Claude API:

```python
def generate_message(self, messages, max_tokens):
    try:
        response = self.anthropic.messages.create(
            model=MODEL,
            system=IDENTITY,
            max_tokens=max_tokens,
            messages=messages,
            tools=TOOLS,
        )
        return response
    except Exception as e:
        return {"error": str(e)}
```

Here `self.anthropic` is the Anthropic Python SDK client, `MODEL` is `"claude-opus-5-6"`, `IDENTITY` is the system prompt and `TOOLS` is the list of tool definitions. Callers supply only the messages and the token limit. The method catches any exception and returns it as `{"error": str(e)}`, so each caller has to check the result for `"error"` before reading its content.